**Q: Which tool names in the Pliant connector for Claude deal with cards and approvals?**

The tool list for Pliant, a corporate card and spend management platform, includes these five in its Claude marketplace listing:

- `approve_card_request`
- `approve_limit_change_request`
- `assign_card_project`
- `assign_card_team`
- `claim_card_copilot`

Two begin with `approve_`, two begin with `assign_card_`, and `claim_card_copilot` stands on its own. The listing describes the connector's Cards feature area as requesting cards, changing limits, locking or unlocking cards, and approving requests. It also states that card requests and limit changes follow your organization's approval rules and that changes require your approval.